Two colleagues designing a procurement assistant disagree. One wants the fewest possible exchanges with Claude, while the other wants to keep hundreds of detail-laden purchase records away from the model.

For data like theirs, the Claude Cookbook's guidance favors Programmatic Tool Calling (PTC) on the Claude API, in which Claude writes code that calls tools in the Code Execution environment and trims results before they reach its context window. The Python tutorial published November 24, 2025 acknowledged that PTC may add round trips compared with traditional tool calling, but called the increase minimal. It concluded that PTC's token efficiency gains far outweigh that increase, especially with large, metadata-rich datasets. Its expense example on `claude-sonnet-4-6` supported the point: total tokens fell from 110,473 with traditional tool calling to 15,919 with PTC, an 85.6% reduction, while elapsed time dropped 1.4%.